"I sent you both of them yesterday," says Lena's lab partner, meaning a skill and a plugin that he shared with her alone in Claude. Lena, a research assistant, has scrolled through the catalog twice and found neither.

She is looking in the wrong place. Claude's unified directory is for browsing and installing skills, connectors, and plugins, but skills and plugins that a colleague shares with someone directly don't appear in it. They go straight to the recipient's skills list.

For the skill, Lena checks her own list in Customize > Skills. For the plugin, she opens Customize > Plugins and looks under "Shared with you," where plugins that a colleague has shared with her directly are listed.